Numbers Game – Square, the Claude marketplace plugin that accounting firms use to book and manage their clients' Square activity, includes a task for chasing what is owed. It shows a client's Square invoices by days past due. Beyond that view, customers, invoices and subscriptions are available on request. The plugin's listing names this task "Chase what's owed" among the things a user can ask Claude to do.